**Q: Collector listens on 4318. Can I just add `:4318` to the endpoint for Cowork cloud sessions?**

Avoid it. When the **OTLP endpoint** URL names a port other than 443, such as `:4318`, OpenTelemetry events from Cowork sessions that run in the cloud can fail to arrive. Make the collector available on port 443, which an `https://` URL uses when no port is named. You don't have to reconfigure the collector itself: place a load balancer or reverse proxy listening on 443 in front of it, then enter that load balancer's or proxy's URL in the **OTLP endpoint** field in **Organization settings > Data and privacy**. Cowork monitoring is available on Team and Enterprise plans.